**Backfilling a year of Claude Code metrics: cost and availability**

*Planning a one-off load into our warehouse. Each request covers one day, so that's hundreds of calls. Will it be billed, and will old days still be there?*

You won't be billed: calls to the Claude Code Analytics API are free. Historical Claude Code analytics data is retained and stays accessible through the API, with no specified deletion period. Loop over the dates you want, passing each as `starting_at` in YYYY-MM-DD format (UTC). Setting `limit` higher than the default of 20, up to the maximum of 1000, reduces the number of pages per day. The `estimated_cost` values in the records describe Claude Code usage by model, in cents USD, and are not charges for the analytics calls.